**Q: I've come up with a totally new interaction pattern that nobody has built yet, and I'm excited about it. Should I push to get it straight into the MCP spec?**

Start with an extension instead. New patterns are best tried in Model Context Protocol (MCP) extensions first.

The design principle behind this is "standardization over innovation." MCP standardizes patterns that have already proven valuable: it looks for conventions that work across multiple implementations and codifies them, rather than inventing new paradigms and hoping they get adopted. An idea that nobody has implemented doesn't have that track record yet. Once your pattern works across multiple implementations, it becomes the kind of convention MCP looks to codify.